**`keep-names.sh` didn't work on my first try at upgrading self-hosted Claude Managed Agents with Compose. I reran it and copied `.env`. Surely the server would warn me if anything else were missing?**

It wouldn't warn you about the settings file. Without your `compose.config.yaml`, the server starts with default settings and says nothing about it.

Whenever `keep-names.sh`, which records database and volume names in `.env`, failed or didn't run the first time, copy the settings file as well. Run this from the old Compose directory, replacing `<new-directory>` with the new Compose directory's full path:

```bash
cp compose.config.yaml "<new-directory>/"
```

Afterward, redo any edits for the new release in each file that you overwrote.